The greeting-card startup has a single verse-writing agent, and a new hire is asked when each revision of it was made. He would like a compact answer in the terminal without copying an identifier by hand.

Two chained `ant` CLI commands cover this for Claude Managed Agents (beta). The first captures one agent ID in a shell variable, and the second lists that agent's versions:

```sh
FIRST=$(ant beta:agents list --transform id -r --max-items 1)
ant beta:agents:versions list --agent-id "$FIRST" --transform '{version,created_at}' --format jsonl
```

In the first line, `--transform id -r` yields the bare ID and `--max-items 1` bounds the list to one result. In the second, the GJSON path `'{version,created_at}'` keeps only those two fields of each version, and `--format jsonl` prints each version as its own JSON line.